Nadia, a contractor, finds that her client's Sentry organization rejects tokens tied to an individual user, so the Sentry autofix quickstart in anthropics/claude-quickstarts can't read its issues through MCP. She needs another way for an agent to reach Sentry.

Sentry's REST API does accept the `Bearer` authorization scheme for org auth tokens, which the organization issues. A Claude Managed Agents agent can therefore call that API from the sandbox with an `environment_variable` vault credential instead of MCP, once `sentry.io` is in the environment's `allowed_hosts`.

There is a cost: that agent has no MCP tools, so it has no Seer, Sentry's root cause analysis. An earlier revision of the Sentry triage quickstart shows the pattern, and Nadia can read it from the repository's history:

```bash
git show 97c825e:managed-agents/sentry/README.md
```